Preparing a shell to pause an agent on a self-hosted Claude Managed Agents server starts with making sure the terminal points at that server. What follows depends on the credential. If you sign in with a single sign-on token instead of the server API key, two environment variables need attention in that same terminal: clear `ANTHROPIC_API_KEY` by unsetting it, and put the token in `ANTHROPIC_AUTH_TOKEN`.